**Same starting behavior, same migration work**

Picture an integration that forces a tool call, switches thinking off with `thinking: {type: "disabled"}`, declares `computer_20251124`, reads narration between tool calls from `text` blocks, and runs under Legacy ZDR (legacy zero data retention). Every one of those points needs attention on Claude Fable 5.2. The description fits two models equally: Claude Opus 5 and Claude Opus 4.8. Because of that overlap, Claude Opus 4.8 code can reuse the Claude Opus 5 migration steps.